An engineering lead at a fitness-coaching company maintains phone, desktop and browser versions of an app with Zoom meetings inside. Before assigning tickets, he needs to know which class each team should look for to read the state of Zoom's AI assistant.

The AI Companion reference in the partner-built Zoom plugin for Claude (in Anthropic's knowledge-work-plugins repository) shows that the Zoom Meeting SDK names its AI Companion controller differently on each native platform:

| Platform | Controller |
|---|---|
| Android | `InMeetingAICompanionController` |
| iOS | `MobileRTCAICompanionController` |
| Windows | `IMeetingAICompanionController` |
| macOS | `ZoomSDKMeetingAICompanionController` |
| Web | Limited (settings-based) |

Each of his four native teams therefore gets its own class name. The browser team needs a different ticket, because the Web SDK doesn't expose direct AI Companion controls; account settings, meeting settings and host controls determine the behavior there.